The people team at a translation bureau wants a "your first day with Claude" anniversary message for each employee. The developer switched on the organization's event history last month and finds that long-time users appear to have started only then.

This follows from how the Compliance API Activity Feed begins. Recording starts at the moment the Compliance API is first enabled for the organization, and nothing that happened earlier is backfilled. The earliest entry for a veteran user is therefore not their first day, and the feature needs another basis for those people.

One exception affects how the oldest entries are read. When an organization is enrolled in Access Transparency, those events are recorded even while the Compliance API is off, so some can predate the first enablement. In that case the feed's oldest timestamp does not mark when full recording began.